**Claude for M365 dictation: alternatives in Office on the web**

Claude for M365 dictation, the feature for speaking prompts rather than typing them, is unavailable in Office on the web because browser-hosted add-ins cannot access the microphone. Web users of Claude for Excel, PowerPoint, Word, or Outlook have two substitutes. They can use the dictation built into their operating system, or they can use the dictation feature of their Office application.